A contributor who has edited one of the Claude for Teachers agent skills, such as `k12-lesson-prep` or `k12-lesson-differentiation`, checks the result by loading the changes into Claude. Loading a skill into Claude is also how an unmodified skill is tested. This is the testing method stated in the CONTRIBUTING.md file of the GitHub repository anthropics/k12-teacher-skills.